The `you >` prompt is where the computer-use-best-practices agent, a macOS quickstart in Anthropic's claude-quickstarts repository, waits for a follow-up message. It appears once the model stops calling tools; until then the loop keeps repeating its cycle of streaming a response, running the requested tool and printing usage. Pressing Ctrl-C at any time interrupts the current turn and drops to the same prompt. Entering an empty line there exits the session.